### Stale data risk with EFS status webhooks?

*Two `user_profile.program_status_updated` events arrived close together for one customer. We offer Enterprise Frontier Safeguards (EFS) through our platform on Claude. Which event has the status I should trust?*

Neither of them. Each event is a signal that the customer's status might have changed, so use it as a cue to look. Take the ID in `data.user_profile_id`, retrieve that user profile, and read `programs.efs` (`Programs.Efs` in C# and Go). The status on the profile can be newer than the event that prompted the lookup, which makes the retrieved profile the thing to act on. Run it through the same logic as your scheduled approval check: for example, a `programs.efs.status` of `rejected` for an EFS customer means moving their traffic off EFS.